**hubspot and salesforce plugins**

The hubspot and salesforce plugins are the two CRM (customer relationship management) plugins in anthropics/claude-tag-plugins, the repository of plugins for @claude (Claude Tag). The hubspot plugin covers contacts, companies, deals and tickets, along with CRM search and associations. The salesforce plugin covers querying records, CRUD (create, read, update, delete) operations on objects, describing schema, and composite requests.